**Worked example: auditing an orchestration script in a limited sandbox**

A team uses Claude Managed Agents (beta, header `managed-agents-2026-04-01`) and has a script that runs in a `limited` cloud sandbox with a key from the session's organization. They predict each step's result once the staged errors, which begin on December 14, 2026, have reached their sandbox.

| Step | Predicted result |
| --- | --- |
| Read an agent | Not affected |
| Create a new session | 400 |
| Add a file to a session | 400 |
| Rotate a repository's token | 400 |
| Send a session event | 400 |
| Unpause a deployment | 400 |
| Send a Messages API request that redeems a fallback credit | 400 |
| Write a file in a store mounted under `/mnt/memory/` | Allowed as the store's access mode permits |

Each 400 row could return 400 or 403 if another organization owned the key, and the agent read would then return 403. The file write differs in kind from the other rows: it is not a Claude API call, so the memory store restrictions do not reach it.

Two planned additions get reviewed as well. The first starts a self-hosted worker in the same sandbox. Its tool results travel as session events, so they would meet the same 400. The second triggers a Claude Code routine owned by a trusted partner organization. Because the routine's token serves as the key and belongs to another organization, that request would return 403 despite the trust.

The team moves the six failing steps out of the sandbox and drops both additions from the script.